Months ago, Dele capped a research workspace at his university lab during a grant shortfall. Funding is back, and he wants the workspace to follow the organization's limit again. His first idea was to type in a very large number. The Claude API's Set Workspace Rate Limits endpoint, `POST /v1/organizations/workspaces/{workspace_id}/rate_limits/{rate_limit_id}`, has a direct way to remove the cap. Sending `null` as the `value` clears the workspace override, meaning the workspace's own setting for that limiter type, and the workspace falls back to the organization limit:

```json
{"limits": [{"type": "output_tokens_per_minute", "value": null}]}
```

An integer `value` does the opposite and sets the override. It has a minimum of 0 and a maximum of 9007199254740991. Zero is therefore an override value, and only `null` clears one.